Before any assumptions are listed, Claude is instructed to spend 10-15 minutes learning about the project. It asks what keeps the user up at night, what the scariest assumption is, how long the work should take, and whether the user is, for example, a graduate student, postdoc, PI or startup founder. It also draws the biological question, technical approach and novelty from the Skill 1 summary. This opening step is Phase 1, Extract Project Assumptions, in the Risk Assessment and Assumption Analysis skill of Anthropic's Bio-Research plugin.